**Instrument settings in ASM: one place for all of them, or split?**

They are split by whether the setting is standard. The instrument-data-to-allotrope skill's Field Classification Guide (bio-research plugin, anthropics/knowledge-work-plugins) puts standard instrument settings, such as `flow rate` or `compartment temperature`, in the Allotrope Simple Model (ASM) `device control aggregate document`. Vendor-specific settings, meaning fields that don't map to standard ASM terms, go in the `custom information document`. The guide's liquid handler example nests that document inside a device control document:

```json
"device control document": [{
  "device type": "liquid handler",
  "custom information document": {
    "probe": "2",
    "pod": "Pod1",
    "source labware name": "Inducer",
    "destination labware name": "GRP1"
  }
}]
```